An interactive page with sample strings, match groups and live highlight is a regex builder. One with a visual timeline, interval and day toggles is a cron schedule builder, while type selection, a field picker and nested resolvers describe a GraphQL query builder. These three ideas for single-file HTML playgrounds appear in the list of example topics in data-explorer, a template of the playground skill in the Playground plugin for Claude Code.